An IT director at a retail chain is extending Claude Code from a small pilot group to several hundred engineers. Team leads, administrators, and individual developers should each be allowed to do different things, and he is comparing plans to see which one supports that.

Claude for Enterprise is the match, because it adds three things on top of Claude for Teams: domain capture, role-based permissions, and the compliance API. Role-based permissions address his need to vary access by role. The plan is best for larger organizations with security and compliance requirements, whereas Claude for Teams, with its collaboration features, admin tools, SSO, billing management, and server-managed settings, is best for smaller teams.

Claude for Teams is self-service, but Claude for Enterprise begins by contacting sales at anthropic.com/contact-sales. The director then invites team members from the admin dashboard, and they log in to Claude Code with their claude.ai accounts.